A locksmith training app in Rust carries a home-made retry: when Claude declines a trainee's question, the app builds a second request and sends it to another model. The maintainer would like to delete that code.

Server-side refusal fallbacks, a beta feature of the Claude API, move this handling to the server. They matter in Rust because the `anthropic` crate (in beta) has no refusal fallback middleware. The feature's beta name is `server-side-fallback-2026-07-01`. Pass it to `.add_beta(...)` and pair it with the `fallbacks` setter on the `MessageCreateParams` from `anthropic::types::beta::messages`:

```rust
let params = params
    .add_beta("server-side-fallback-2026-07-01")
    .fallbacks(BetaFallbacksParam::Default);
```

Both calls are needed, since setting the field does not add the header. Send the request with `client.beta().messages()`. On a platform that lacks server-side `fallbacks`, the app should keep its own retry on the fallback model.